**One update for the model, prompts, and advisor**

Moving a Claude Managed Agents (beta) agent to a newer model often involves several edits: the model ID, the settings worth keeping, a system prompt revised for the new model, and perhaps a different advisor, which is the second model the agent consults. All of them go into a single agent update. The ID and the chosen settings travel together as one object, because any setting absent from it is reset. That object is the value of `model` (`Model` in C# and Go), and the prompt and advisor changes ride alongside it.